# Runbook: moving an EFS workspace to a different S3 bucket

Use this runbook when a workspace on Enterprise Frontier Safeguards (EFS, in beta) already keeps its Sealed Safety Data in one customer-owned Amazon S3 bucket and should move to another through the Admin API. It covers the API actions within the Change your bucket procedure.

**Leave the old bucket attached.** Detaching it first opens a gap in which new Sealed Safety Data can go to Anthropic-managed storage.

**Register and activate the new bucket.** Registration gives the bucket an External Storage ID. Activation is a request without a body. In Python, with the new bucket's ID as the argument:

```python
client = anthropic.Anthropic()

storage = client.beta.organization.external_storage.activate(
    "estrg_01SDCCSbTxrXDpWc1phhtcfK"
)

print(f"status: {storage.status.type}")
```

Anthropic examines the bucket, its KMS key and the roles during the call. Continue when the status is `available`, which means every check passed.

**Send the attach request with the new ID.** Update the workspace so that `inference_data_privacy.safeguards_storage` names the new bucket. If `transcripts_storage`, the field for Transcripts and Safety Cases, names the old bucket, change it to the new ID in that same request.

**Confirm the result in the bucket itself.** Look for new objects under `slab/` or `safeguards-data/slab/`. A status of `active` is not confirmation, and neither is the workspace's configuration when you read it back. When another workspace already sends data to the destination bucket, object arrivals are not evidence, so ask your Anthropic account team before real traffic flows.

**Wait out the rollout.** Anthropic's servers don't adopt an attach all at once. Keep to test requests with no sensitive data until 10 minutes have passed since the first new object appeared.